To locate Zoom meetings, their recordings, and their associated materials from Claude, seven tools are relevant. Four carry meeting or recording terms in their names: `search_meetings`, `recordings_list`, `get_meeting_assets`, and `get_recording_resource`. The other three are `ask`, `search`, and `search_describe_capabilities`. All seven belong to Zoom for Claude, the Claude marketplace connector whose tagline is "Search, recap, and act on your Zoom meetings."